Every time a user opens the tool picker in Priya's desktop assistant, her Model Context Protocol (MCP) client asks each connected server for its tools again. She has no way to tell whether the copy she fetched a minute ago is still good.

The time-to-live (TTL) from MCP proposal SEP-2549 (created 2026-04-09, Final) addresses this. The server returns a `ttlMs` value on results such as `tools/list`, telling the client how long the response may be considered fresh before re-fetching. Priya's client can store the list, note when it arrived, and reuse it while it is fresh.

Caching feature lists this way lets a client depend less on notifications pushed by the server, and the proposal describes the change as fully backward compatible. Because SEP-2549 records the design as accepted, the current MCP specification governs the exact requirements.